A product marketer watches an attempt to register a competitor fail even though the Facebook link opens correctly in her browser. Her instinct is to try the mobile address next, then the short one.

The QuickDesign skill tells Claude not to do that. If `quickdesign spy add <slug-url>` returns a 400 error with this message, the Playwright probe that turns the URL's slug into a numeric ID has given up:

```
Could not resolve "..." to a numeric Facebook page ID
```

The skill attributes such failures to an unusual Facebook handle and notes that they can happen even when the URL is the brand's actual one. Instead of retrying URL variants, Claude asks the user for the page's numeric ID and passes it to `quickdesign spy add <numeric-id>`. That path skips Playwright and goes straight to the Meta API when adding the brand to Spy Brands, QuickDesign's competitor ad library.